Every upload that Claude attempts to S3 fails with HTTP 502, while listing the same bucket works. Marcus, a DevOps engineer, opens CloudTrail and finds that the role's `AssumeRoleWithWebIdentity` event succeeded, so the trust policy seems fine.

He is right about that. The role is connected through Claude Tag's federated agent access, where Agent Proxy signs Claude's AWS requests with the role's credentials. A 502 whose reason begins `injection failed ("<connection name>")`, alongside a successful sign-in event, means that Agent Proxy couldn't sign the request, so it never left for AWS. CloudTrail can also show no new event, because Claude reused credentials from an earlier sign-in. The connection name can be missing, for example where Claude has channel-only access.

This failure repeats for one kind of request, such as every call to one host. Marcus should read the rest of the reason, which names the cause.